# How to list a Plugin's installation settings with curl

These steps read the installation settings of an organization-owned Plugin, the records that say which members it is for, through the Claude API's Plugins API. That API serves Claude Enterprise organizations only; Claude Platform (Claude Console) organizations and organizations with HIPAA readiness enabled cannot use it.

1. **Pick a credential.** Use an Admin API key that has the `read:plugins` or `read:org_audit` scope. A Compliance Access Key with `read:compliance_org_data` also works, but that scope is accepted only while the Compliance API is enabled.

2. **Find the Plugin's ID.** It goes in the path as `plugin_id` and begins with `plugin_`, for example `plugin_01JyHfbRkZvD1gW7oTqXc3Ne`.

3. **Choose the headers.** The endpoint accepts `anthropic-beta: ce-plugins-2026-09-01` without requiring it. If you leave that header out, the request has to carry `anthropic-version`.

4. **Send the request.** This call omits the beta header, so it includes the version header:

```bash
curl https://api.anthropic.com/v1/organizations/plugins/$PLUGIN_ID/installation_settings \
    -H 'anthropic-version: 2026-10-21' \
    -H "Authorization: Bearer $ANTHROPIC_API_KEY"
```

5. **Read the objects in `data`.** Each one has six fields:
   - `type` is always `plugin_installation_setting`.
   - `plugin_id` identifies the Plugin.
   - `target` says whose setting this is.
   - `installation_preference` is the setting that the target holds.
   - `created_at` is the time the target was first given a setting for this Plugin.
   - `updated_at` is the time that setting last changed.